# Glossary: the fields and values behind a blocked plugin version

These entries cover the `content_scan` object that the Claude Platform Plugins API returns with a plugin version. A content scan checks a version's files, and its result can block that version.

**`status`.** Read this field first, because it decides what the other fields mean. The values met in troubleshooting are `processing`, `completed` and `errored`.

**`assessment`.** An `errored` scan has none.

**`pass`, `warn`.** These results do not block the version.

**`fail`.** The scan is `completed` and blocks the version. Either change the files and store a new version, or accept the concern by allowing the failed scan in claude.ai.

**`unknown`.** This is the other blocking result of a `completed` scan. Store a new version. When that one reads `unknown` too and nothing in the files can be changed, contact support.

**`reason`.** With `fail`, it names the main concern. With `errored`, it is not a concern about the plugin at all and only says why no result exists:

- `scan_invalid_archive`: the scan refused the archive or could not process it.
- `scan_did_not_finish`: the scan did not finish, or its result is no longer available.
- `scan_unavailable`: the scan could not run, or its result is unavailable at the moment.
- `null`: a compliance configuration prevented the scan.

Requests that send the `ce-plugins-2026-09-01` beta receive these strings with hyphens in place of underscores.

**"Scanning enabled".** The API has no such field. Treat a blocking result as real unless you know that content scanning is off. While it is off, a scan normally blocks nothing and you can go on with the version, but the stored result counts as soon as someone turns scanning on.